**`anthropic.message.count_tokens.input_tokens`**

`anthropic.message.count_tokens.input_tokens` is an `int` attribute that holds the token count returned by a `POST /v1/messages/count_tokens` request. It appears on the `anthropic.messages.count_tokens` OpenTelemetry span that the Anthropic SDK emits, and never on the Claude API's span of the same name. The SDK span also has `gen_ai.request.model`, the request's model, which the API span lacks too. The count isn't usage, so leave it out of any sum of token usage.